**Q: I turned on Omit resource parameter and the server vanished from Claude Desktop. Why?**

The managed MCP server entry probably misses a requirement, in which case Claude Desktop doesn't load it. With **Omit resource parameter** set to **On**, the entry needs all of these:

- **Client ID**
- **Scope** with at least one scope besides `openid`, `profile`, `email`, `address`, `phone`, and `offline_access`
- **Tenant ID**, a single **Authorization server** entry, or **Authorization URL** and **Token URL** with **Authorization server** empty

Look in `main.log` for this line, which comes with the reason:

```
managedMcpServers entry "<name>" dropped
```